# Where you run Claude Fable 5.2 changes the migration

The same request can be valid in one deployment of Claude Fable 5.2 and wrong in another. Work through these branches by organization first and by platform second.

## By organization

- **Legacy ZDR.** If the organization ran Claude Opus 5.5 under a legacy zero data retention arrangement, start here. Turn on 30-day retention for the workspace, or confirm eligibility with the Anthropic account team, before doing anything else.
- **Customer-managed encryption keys (CMEK).** Structured outputs, meaning strict tool use and JSON outputs, are unavailable for Claude Fable 5.2 and Claude Mythos 5.2. Delete `strict: true` and `output_config.format`, use `tool_choice` `auto` with an instruction that names the tool, and check the output or tool input in your code.
- **Rate limit tier.** Claude Fable 5.2's limit is its own, apart from Claude Opus 5.5's, and each tier has lower token limits. Check it ahead of moving production traffic.

## By platform

- **Fast mode, listed as available.** Where fast mode is listed for the model you move to, Messages API requests keep `speed: "fast"`, and cost should be re-baselined against fast mode prices. The `fast-mode-2026-02-01` beta header is unnecessary, although Claude API requests that include it continue to work.
- **Fast mode, Claude in Microsoft Foundry.** This platform is the exception. Leave out `speed` and send requests to a `claude-fable-5-2-fast` deployment, for deployments hosted on Anthropic.
- **Fast mode, anywhere else.** Remove `speed: "fast"` on unlisted platforms and hosting options, and in Claude Managed Agents.
- **Computer use.** Amazon Bedrock is the only platform where Claude Fable 5.2 doesn't return a 400 error for a `tools` entry of type `computer_20251124`, a tool Claude Fable 5 accepts with its beta header. On other platforms, declare the `computer_toolset_20260801` toolset.